**Q: Ugh, I've corrected Claude Code on the same export style three times now. How do I make it stick?**

Turn the correction into a rule in CLAUDE.md, the file where you record project conventions so every Claude Code session starts with that context. You can ask Claude Code to add the rule for you:

```text
you keep using default exports when this project uses named exports. add a rule to CLAUDE.md so this stops happening
```

To capture what's worth remembering for next time more broadly, ask for a recap and suggestions:

```text
summarize what we did this session and suggest what to add to CLAUDE.md
```

The first prompt records one specific rule, while the second has Claude Code propose additions based on the whole session.